# Code review: flattening a List User Activity row in Python

This function flattens one entry of the `data` array returned by List User Activity (`GET /v1/organizations/analytics/users`, for Claude Enterprise organizations using an API key with the `read:analytics` scope).

```python
def flatten(row):
    return {
        "email": row["user"]["email_address"],
        "edits": row["cowork_metrics"]["file_edit_count"] or 0,
        "searches": row["chat_metrics"]["web_search_count"],
        "unified_convos": row["chat_cowork_unified_metrics"]["chat"]["distinct_conversation_count"],
    }
```

**The `email` line.** The `user` object has `type` (always `user`), `id` (a tagged identifier such as `user_...`) and `email_address`, but the whole field is null on rows aggregated across users. Indexing into it crashes on such a row.

**The `edits` line.** `file_edit_count` is the number of successful Edit, MultiEdit, Write and NotebookEdit calls in Cowork sessions. While the organization does not have the file-edit metrics enabled, the value is null, never 0. The `or 0` erases that distinction and reports an unmeasured value as no edits.

**The `searches` line.** `web_search_count`, the number of web searches performed, sits at the top level of the row. The code looks for it one level too deep.

**The `unified_convos` line.** `chat_cowork_unified_metrics` holds activity from periods when the member had Chat and Cowork unified (Cowork's features inside claude.ai chat) turned on, divided into `chat` and `sessions`. The response omits the field where the feature is not available, and its type also allows null, so both cases need handling.

Revised version:

```python
def flatten(row):
    user = row["user"]
    unified = row.get("chat_cowork_unified_metrics")
    return {
        "user_id": user["id"] if user else None,
        "email": user["email_address"] if user else None,
        "edits": row["cowork_metrics"]["file_edit_count"],
        "searches": row["web_search_count"],
        "unified_convos": unified["chat"]["distinct_conversation_count"] if unified else None,
    }
```